# Tabletop exercise: a Kubernetes restore under Argo CD

This exercise rehearses a database restore of self-hosted Claude Managed Agents on Kubernetes, where paused agents must stay paused. The facilitator reads each event, and the team answers.

**Event 1. Argo CD manages the deployment.** Turn off its automated sync first, or it can undo your changes and restart what you stop. Sync stays off until everything runs again and its source matches what you deployed.

**Event 2. Each `cma-dispatcher` Deployment is scaled to 0, yet a suspect sandbox is still active.** Pods keep running after the scale-down, so stop each suspect sandbox yourself. Your workers and the applications that call the server are stopped too.

**Event 3. Someone reads one page of the agent list.** That is too little. An administrator reads every page of `GET /v1/agents?include_archived=true` and notes each agent whose `status.type` is `pausing` or `paused`. On Kubernetes, the list is read once more just before the servers stop. Each noted agent is paused again after the restore.

**Event 4. No server runs, and the new release's servers won't start.** The list then waits until after the restore, when it lacks pauses made since the backup. Pause every agent, archived ones included, and unpause an agent that wasn't noted only if you're sure it wasn't paused before.

**Event 5. The backup is restored, short of the "Start the old server" step.** Run `helm upgrade` on the server chart and leave the sandbox chart alone, because upgrading it starts sandboxes.

**Event 6. The servers are autoscaled and stay down.** The usual `helm upgrade` doesn't start them, so follow the two-step procedure for autoscaled servers.

**Event 7. `helm upgrade` fails although the servers are ready.** Fix that before continuing.